**Worked example: a knowledge check quiz**

An instructor taking Claude Academy's AI Fluency for Educators course chooses the knowledge check quiz option from Lesson 4 for an introductory statistics unit.

She opens by referencing her learning objectives, explaining the level of understanding she is assessing, and saying that the quiz is formative. She also discusses her approach to academic integrity, since her students have access to AI too. The course takes up this challenge directly, and its position is that AI fluency helps educators design assessments that promote authentic learning.

The course recommends 5-10 questions of varying difficulty, so she settles on eight. Some are multiple choice, some short answer, and some application questions, and each one is connected to a specific objective. She asks the AI to help write clear question stems and plausible distractors, which are the wrong options in a multiple-choice item. Together they write detailed explanations of why each right answer is right and each wrong answer is wrong.

The final check is her responsibility. She verifies that all eight answers are correct, looks for unintended bias or confusion, confirms that the challenge level is appropriate, and considers how a student might misinterpret each question.

Part of that check is what the course's 4D framework calls Diligence. For learning materials, Diligence includes verifying accuracy and checking for bias, and it also extends to protecting sensitive data and being transparent about the role AI had in the work.